A game studio's build-debugging agent accumulates a huge history over days of work. The developer who operates its self-hosted Claude Managed Agents server wants to know how big that history can get before the session dies.

The relevant setting is `limits.max_event_read_bytes`, with the environment variable `CMA_LIMITS__MAX_EVENT_READ_BYTES`. It is the largest number of bytes of a single thread's events that the server will read into memory. When a turn reads a thread bigger than that, the session ends.

The default value, `0`, does not mean unlimited. It tells the server to work out the limit from the container's memory limit. To learn the actual number, the developer opens the server's startup log and finds the `event read limit` line, which shows the value in effect.